A tester at an online chess academy is writing friendly on-screen messages for when students fail to get into a lesson. She needs the list of numbers to map, including a missing password versus a mistyped one.

The Zoom Video SDK for Windows places session errors in the 3000+ range of `ZoomVideoSDKErrors`, each name prefixed `ZoomVideoSDKErrors_`:

| Code | Name |
|---|---|
| 3001 | Session_Join_Failed |
| 3002 | Session_No_Rights |
| 3003 | Session_Already_In_Progress |
| 3004 | Session_Dont_Support_SessionType |
| 3005 | Session_Reconnecting |
| 3006 | Session_Disconnecting |
| 3007 | Session_Not_Started |
| 3008 | Session_Need_Password |
| 3009 | Session_Password_Wrong |
| 3010 | Session_Remote_DB_Error |
| 3011 | Session_Invalid_Param |

For the password cases she maps 3008 to "password needed" and 3009 to "password wrong". The eleven values run consecutively, as listed in the partner-built Zoom plugin's Windows API reference.